**I want one answer from Claude Code and then my shell prompt back. I tried putting my question in quotes after `claude`, but it opened a full session. What's the right way?**

Add the `-p` flag. The shell command `claude -p "query"` runs a one-off Claude Code query and then exits:

```bash
claude -p "explain this function"
```

What you ran was the `claude "task"` form, which starts interactive mode with your text as the initial prompt, and that is why a session opened. With `-p` in front of the quoted text, Claude Code handles that single query and quits.